A solo practitioner types a question into Claude about how state courts interpret a contract doctrine, and wonders whether she must steer each stage of the research herself. With the CoCounsel Legal plugin, the question matches the `cocounsel-legal:deep-research` skill. Its description names three triggers: a user specifically requests legal research or Westlaw Deep Research, a user asks for CoCounsel Legal support, or a user asks a question that requires explaining, analyzing, or synthesizing U.S. law. Her question falls under the third, so she does not have to name the product.

She also need not manage the steps. The skill is written to run the full research cycle autonomously, in three parts: start the research, poll until it finishes, and deliver the report.